A transcript that stays in place until you delete it is the normal behavior of a session in Claude Managed Agents, the beta feature where a session is a stateful agent instance within an environment. On the question of Zero Data Retention (ZDR), only self-hosted Managed Agents under Legacy ZDR qualifies. Outside that case, Managed Agents has no ZDR eligibility.